Stable key ordering in `tool_use` content blocks is something to verify when Claude's prompt caching misses unexpectedly. A `tool_use` block records a tool call and is sent back as part of the conversation. Some languages, Swift and Go among them, randomize key order during JSON conversion. The serialized prompt then differs between requests and the cache breaks. Make the application emit those keys in the same order every time.